**Line-by-line commentary: how `tls.crt` is made and how the MCP tunnel proxy finds it**

In the local setup for MCP tunnels on Claude Platform (research preview), the proxy terminates inner TLS with a certificate signed by your own certificate authority (CA). The commands below are for macOS or Linux and assume that `data/ca.crt`, `data/ca.key` and `TUNNEL_DOMAIN` already exist.

```bash
cat > data/tls.ext <<EOF
subjectAltName = DNS:${TUNNEL_DOMAIN},DNS:*.${TUNNEL_DOMAIN}
authorityKeyIdentifier = keyid,issuer
extendedKeyUsage = serverAuth
EOF
```

The `subjectAltName` line names two DNS entries, the bare tunnel domain and its wildcard form. The other two lines set `authorityKeyIdentifier` to `keyid,issuer` and `extendedKeyUsage` to `serverAuth`.

```bash
openssl req -newkey rsa:2048 -nodes \
  -keyout data/tls.key -out /tmp/server.csr \
  -subj "/CN=${TUNNEL_DOMAIN}"
```

This writes the key to `data/tls.key` and a certificate signing request to `/tmp/server.csr`, with the tunnel domain as the common name.

```bash
openssl x509 -req -in /tmp/server.csr \
  -CA data/ca.crt -CAkey data/ca.key -CAcreateserial \
  -out data/tls.crt -days 90 -extfile data/tls.ext

chmod 644 data/tls.key
```

The CA signs the request for 90 days, applying the extension file, and `chmod` sets the key's mode to 644. PowerShell users place the request in `data/server.csr` and skip `chmod`.

```yaml
    volumes:
      - ./config/mcp-proxy.yaml:/etc/mcp-gateway/config.yaml:ro
      - ./data:/data:ro
```

These Compose mounts on the `mcp-proxy` service are both read-only. The second exposes the host's `data` folder as `/data`, so the config's `tls.cert_file` is `/data/tls.crt` and its `tls.key_file` is `/data/tls.key`. The container comes from `us-docker.pkg.dev/anthropic-public-registry/images/mcp-proxy`, pinned by sha256 digest, and its companion image `cloudflare/cloudflared` is pinned the same way.